To find the report on the `media/` prefix beneath `safeguards-data/`, look in `safeguards-data/inventory/`, which also receives the matching report for `slab/`. The daily reports on `slab/` and `media/` themselves arrive in `inventory/`. No second bucket is involved, and the bucket policy lets Amazon S3 write the reports. The mechanism is S3 Inventory, as configured for customer-owned storage in the Enterprise Frontier Safeguards beta.